**Claude Code basics in Build with Claude**

Claude Academy's Build with Claude collection includes introductory material on Claude Code. That material addresses three things: what Claude Code is, how it works, and the core workflows for real work. The same collection, which spans Claude Code, the Claude API, and agents, also teaches how to write skills that Claude Code follows when a task calls for them.